The only mechanical engineer at a small fabrication shop has five housing designs worked out on paper and no CAD tool connected to anything. He still wants a written comparison of the five.

Anthropic's claude-for-manufacturing plugin allows for this. Its `trade-study-report` skill is document-only and reads a variant manifest, the table that lists each design variant. The manifest's contract makes it a real design requirement that a person can fill one in by hand when no CAD backend is available.

Three rules follow. The manifest must be a flat table that a mechanical engineer can fill in a spreadsheet, not a CAD-internal dump. Every CAD-specific field must be optional, since a hand-filled manifest has no document IDs, regeneration status or backend. The consumer must not require anything that only a CAD tool could produce. He types the small required core and leaves the CAD fields out.